A cloud consultant supports two clients whose buckets failed verification with the Claude API, one on AWS and one on Google Cloud. He needs to know which piece of the access each client granted deserves a look.

In the Claude API's External Storage beta, each failed check arrives as a `BetaExternalStorageFailedCheck` object, and its `role` field names the part of the customer's access grant that the check is about, for example `ingest`. What that points to depends on the provider. On AWS, it is one of the IAM roles that the customer's setup created. On Google Cloud, it is the grant to one of Anthropic's service accounts.

When the check is not about any such part, `role` is `null`. In that case he turns to the object's `check` name and its plain-language `message`.